A cloud engineer keeps his Claude Code configuration in a custom directory and reruns the provider setup after pinning models earlier. He wants to know which file is really being used, whether his earlier model choices are remembered, and how to pick the larger context size.

Claude Code 2.1.111 improved both setup commands, `/setup-vertex` for Vertex and `/setup-bedrock` for Bedrock, in three ways.

When `CLAUDE_CONFIG_DIR` is set, they show the actual `settings.json` path, so he sees the real location. On a re-run, they seed the model candidates from existing pins, so the models he pinned before feed the list of candidates. They also offer a "with 1M context" option, which appears for supported models.

```
/setup-bedrock
```